Any admin of an Enterprise child organization can see all the groups under the company's parent organization in Claude centralized management (beta, Enterprise plans). The parent's groups include those created manually and those synced from the identity provider's directory, and the console keeps them on its Groups page. Choosing which child organizations can see and use a given group is not possible yet, because the control for it, group availability, has not become available.